**A pairing session: debugging Claude API authentication from an AKS pod**

Priya's pod uses Entra Workload Identity on Azure Kubernetes Service. It sends its Kubernetes-projected token to Microsoft Entra ID, receives an Entra access token, and exchanges that at Anthropic's `POST /v1/oauth/token`.

**Priya:** What should a good exchange look like?

**Tomás:** Test it from inside a labeled pod. You want a `200`, an `access_token` beginning `sk-ant-oat01-`, and `expires_in` given in seconds.

**Priya:** Mine is a `401` `authentication_error` that says `Authentication failed` and nothing else.

**Tomás:** That response is opaque. The deny reason is on the authentication history page in the Claude Console, at `platform.claude.com/keys/workload-identity?tab=history`. Read it, then decode the Entra token and compare its claims with your settings.

**Priya:** Which claims?

**Tomás:** Two have to match exactly. The `issuer_url` on your federation issuer must equal `iss`, which is `https://login.microsoftonline.com/<TENANT_ID>/v2.0` on a v2.0 token. The federation rule's `audience` must equal `aud`, and on v2.0 that is the client ID of the app registration representing the Claude API audience.

**Priya:** Both agree.

**Tomás:** Then confirm that every claim named in the rule exists in the token. A rule matching on an absent claim never passes, and `azp` is absent from v1.0 tokens.

**Priya:** The rule uses `oid` and `tid`, and both are present.

**Tomás:** Subtract `iat` from `exp`. A tenant token-lifetime policy or Continuous Access Evaluation can push the `client_credentials` token past 7,500 seconds.

**Priya:** It's over that.

**Tomás:** Raise `max_jwt_lifetime_seconds` on the issuer to match. A leaked Entra token then stays exchangeable for longer, so keep the `oid` match tight.